**Q: When the Claude beta browser toolset runs JavaScript on a page, the script has to end with `return` to hand a value back, doesn't it?**

It's the opposite: the code must not use `return`. The `javascript_exec` action in the browser toolset of the Claude beta Messages API executes the JavaScript in its `text` field and returns the value of the last expression, so the code is written as the expression to evaluate. It runs in the page context, with access to the DOM, `window` and page variables. The input also accepts an optional `tab_id`. This input evaluates an expression directly, with no `return` in front of it:

```json
{ "text": "1 + 1" }
```